Drafting a little coverage for every neglected dimension in parallel, then applying the whole lot together, is an occasional move in eval hill-climbing on a Claude-powered app. Failure categorization has to justify it first. The evidence required is roughly a dozen dimensions with <=2 failures apiece, none of them covered in the artifact under tuning. With both conditions met, the one-shot round that follows is called a breadth pass.